**`capture_screenshot()` in Python: return value**

`capture_screenshot()` is a sample Python handler for the `screenshot` member of Claude Platform's computer use toolset, `computer_toolset_20260801`. It returns a list with a single `image` block whose `source` holds a base64-encoded PNG:

```python
def capture_screenshot() -> list[ImageBlockParam]:
    return [
        {
            "type": "image",
            "source": {
                "type": "base64",
                "media_type": "image/png",
                "data": PLACEHOLDER_PNG,
            },
        }
    ]
```

`PLACEHOLDER_PNG` is stand-in image data for demonstration. A real executor captures the screen and puts that PNG in `data`.